**Building a test matrix for stop reasons across Claude Fable 5, 5.1, 5.2 and Claude Mythos 5, 5.1. Where is a refusal case needed?**

Four of those five need it. The Claude API can return `stop_reason: "refusal"` from Claude Fable 5, Claude Fable 5.1, Claude Fable 5.2 and Claude Mythos 5.1, so the code that handles their responses must cover that value. Claude Mythos 5.1 runs safeguards that depend on the access program through which it is offered.

Claude Mythos 5 (`claude-mythos-5`) is the one cell you can leave empty. It ran no safety classifiers, so the `refusal` stop reason does not occur on it. Do not carry that exemption forward to Claude Mythos 5.1.